To build a lookup table of attachments, a genealogy site's PHP code uses each item's identifier as an array key. The approach assumes that everything attached to a family-research conversation has one, and one kind of item does not.

On a Claude Managed Agents (beta) session, attached items are called resources. A resource of type `memory_store` has no `id`. Code that walks the `data` returned by `$client->beta->sessions->resources->list()` should test `type` first and skip that entry before touching `id`:

```php
$byId = [];
$listed = $client->beta->sessions->resources->list($session->id);
foreach ($listed->data as $entry) {
    if ($entry->type === 'memory_store') continue; // has no id
    $byId[$entry->id] = $entry->type;
}
```

Order matters inside the loop: the type check comes ahead of the read. File resources, whose IDs look like "sesrsc_01ABC...", pass the check and fill the table.